**Seeing what each Claude Code plugin adds to a session**

To find plugins that bring hooks (by hook configuration or as a mod), check `has_hooks` in Claude Code's OpenTelemetry data; for plugins that bring MCP servers, check `has_mcp`. If the SDK host handles a plugin's MCP connections and Claude Code didn't read that plugin's MCP server configuration, `host_owned_mcp` is `true`. Declared directories for skills, commands and agents are counted in `skill_path_count`, `command_path_count` and `agent_path_count`; these count directories, not individual items. All of them belong to the session-start event `claude_code.plugin_loaded`.